On a long train ride with no signal, a developer is adding Claude to a Java tool that grades crossword clues. He cannot look up the SDK's code online and keeps guessing at import paths.

He does not need to guess, because the Claude API Java SDK groups its types by purpose under `com.anthropic`:

| Package under `com.anthropic` | What it holds |
|---|---|
| `client`, `client.okhttp` | client classes |
| `models.messages` | non-beta request and response types |
| `models.messages.batches` | Batch API types |
| `models.beta` | beta-flag constants |
| `models.beta.messages` | beta-endpoint types |
| `core` | JSON types |
| `errors` | typed exceptions |

For an ordinary grading request through `client.messages()`, he looks in `com.anthropic.models.messages`. Switching to `client.beta().messages()` would move him to `com.anthropic.models.beta.messages`. One name needs care: both of those packages define `MessageCreateParams`, so he imports the one that matches the client path he calls.